**Is it right that most of Epic's customer organizations already had AI running in production, not only in pilots?**

That matches what Epic's SVP of R&D, Seth Hain, said. At Anthropic's event "The Briefing: Enterprise Agents," in a conversation with Jonathan Dahlberg of Anthropic's applied AI team, Hain stated that 85% of the organizations Epic works with were already using AI in production. He gave the figure while answering a question about what was ahead for healthcare and AI, as evidence that things were "moving quickly." The number is Hain's own claim, and it refers to organizations that work with Epic, the company behind MyChart.